A supply planner at a grocery distributor works in spreadsheets all day, and his employer is a customer of Microsoft's workplace AI assistant. He is curious whether Anthropic's model plays any part in what he has inside his workbook program.

It does, through Agent Mode. In its article "Advancing Claude for Excel and PowerPoint," Anthropic states that Claude powers Agent Mode natively inside Microsoft Excel. The people this serves are Microsoft 365 Copilot customers, who can build, edit, and analyze workbooks side by side with Copilot.

Anthropic mentions this in addition to the Claude for Excel add-in, which organizations reach with a Claude account or through an existing LLM gateway. Because the planner's company is a Microsoft 365 Copilot customer, Agent Mode in Excel is where he can build a stock workbook, edit it, and analyze it alongside Copilot.